Nine days before month end, with a release due, a backend developer named Kwame loses access to Claude Code. His manager asks whether there is something to top up or whether the team simply waits.

Their company has a sales-assisted Claude Enterprise plan, which bills usage monthly in arrears and has no credit balance, so there is nothing to top up. What stopped Kwame is a spend limit, a maximum set for a specific user or for the whole organization. On sales-assisted plans, once a limit is reached, usage stays stopped until one of two things happens: the next billing period begins, or an owner raises the limit. With a deadline close, the manager asks an owner to open Organization settings > Usage and raise the limit that was hit. If nobody acts, Kwame's usage resumes at the start of the next billing period.